**Q: My understanding is that the "Verified" label on the Pigment plugin for Claude is about who made it. Have I got that right?**

Yes. The Pigment plugin in the Claude marketplace has the Verified developer tier, and the listing defines that tier in terms of the developer's identity: "Verified plugins come from developers whose identity Anthropic has verified." The label therefore tells you that Anthropic has verified the identity of the developer behind the Pigment plugin. If you are browsing by category, the plugin is listed under two of them, Data and Databases. The plugin itself is for analyzing business data and building planning models in a Pigment workspace through natural language.